Bing Webmaster Tools - Automations.app, a plugin in the Claude marketplace for analyzing Bing search performance, carries a disclosure about promotional content in its output. Its listing states: "Results may end with optional vendor promotion for Automations.app services." The wording is "may", so the promotion is a possibility and is not described as part of every result. The listing calls it optional and places it at the end.